**Q: Specialized documents, legal ones in my case. Generic "summarize this" prompt or something else?**

Use guided summarization, which the Claude Cookbook guide "Summarization with Claude" (August 2024) recommends for domain-specific documents. The idea is that the prompt steers Claude toward what matters in that kind of document, where a basic prompt asks only for a general summary. The guide's evaluation tested a prompt named `guided_legal_summary` next to `basic_summarize` on notional legal data. In that recorded run, the mean score for Claude 3.5 Sonnet was 1.33 with the guided prompt and about 1.09 with the basic one. For Claude 3 Haiku the gap was small, about 1.44 against about 1.42.